**Tool first, feeds last**

Feeds are set after the tool on a Fusion CAM operation, and both values are then read back. The Claude for Manufacturing plugin's CAD adapter reference prescribes that sequence because of two observed behaviors of the Fusion connector. A flute count written through operation parameters fails with no error shown, and the route that does work resets the feeds. That working route is `op.tool`.